**I've built a few plugin skills already. My understanding is that Claude never has to read a bundled script because it just runs it. Correct?**

Not quite, since "never" goes too far. The skill-development skill in Anthropic's plugin-dev toolkit does list three benefits of the executable code in a skill's `scripts/` directory: it is token efficient, it is deterministic, and it may be executed without loading into context. However, the same guidance attaches a note that scripts "may still need to be read by Claude for patching or environment-specific adjustments." Running a script unread is possible, but a fix or an adaptation to a particular environment can still require Claude to read the code.